# Reference card: server-wide `web_tools` limits for self-hosted Claude Managed Agents

Operators of a self-hosted Claude Managed Agents server can constrain the `web_search` and `web_fetch` tools for all agents at once. Three settings do this, and a change to them must be applied after it is added.

| Goal | Setting | Effect |
| --- | --- | --- |
| Keep agents on known sites | `web_tools.allowed_domains` | Agents are limited to the listed domains, subdomains included. |
| Keep agents off certain sites | `web_tools.blocked_domains` | The listed domains are blocked. |
| Shorten what is read per page | `web_tools.max_content_tokens` | The model reads only up to that many tokens of each fetched page. |

**Side effect.** The presence of any of the three turns web tools on. A server that sets only `web_tools.max_content_tokens` therefore gives its agents web tools.

**Exclusive pair.** Blocked domains can't be combined with allowed domains, so a server uses one list or the other.

**What the lists leave open.** Neither list restricts search queries. Every query still travels to the search service.

**New and edited agents.** The server won't save an agent that conflicts with these limits. An agent that lists a domain outside `web_tools.allowed_domains` is one such conflict.

**Agents that already exist.** Tightening a limit can put a saved agent in conflict. Update that agent first, and start sessions with it only afterward.